**Twelve suppliers in, the restaurant manager sees nothing**

A purchasing agent built on the Claude API with Claude Sonnet 5.6 checks produce prices across suppliers for a restaurant group. Partway through a run it keeps calling tools without comment. The developer's fix has been to cancel the job and restart it with a chattier prompt.

Restarting isn't needed. The missing notes are progress updates, a beta feature: short notes that Claude writes between tool calls. An application can ask for one in the middle of a task by sending a turn-scoped system message that requests an update. Anthropic's example "Reminding a quiet agent to send progress updates" shows the pattern.

To read the note, set `display: "updates"` and send the `thinking-display-updates-2026-08-18` beta. The default on Claude Sonnet 5.6, `"omitted"`, leaves update blocks empty. Claude can still skip the update before any given tool call.